**Watching devices, permissions and network quality in a Zoom Video SDK web app**

Network quality reaches a Zoom Video SDK for Web app as `{level, type, userId}` on the `network-quality-change` event. A change in device permission arrives as `{name, state}` on `device-permission-change`. The addition or removal of a device triggers `device-change`, which passes nothing to its callback. These three make up the "Media Events" table in the web reference of the partner-built Zoom plugin in anthropics/knowledge-work-plugins.

```typescript
const client = ZoomVideo.createClient();
client.on('device-change', () => { /* device added or removed */ });
client.on('device-permission-change', ({ name, state }) => { /* permission changed */ });
client.on('network-quality-change', ({ level, type, userId }) => { /* network quality */ });
```